`sandbox_egress_restricted` is an error code that the Update Plugin Marketplace endpoint (`POST /v1/organizations/plugin_marketplaces/{marketplace_id}`) can return, with HTTP status 403. It appears in the response body as the value of `error.details.error_code`. Apart from this code, the endpoint, which belongs to the Claude API's Plugins API for Claude Enterprise organizations, can also return the API's general HTTP errors.